To finish a draft clinical study protocol, the clinical-trial-protocol skill in Anthropic's anthropics/healthcare repository has to add efficacy and safety assessments, adverse event reporting, a statistical analysis plan (sample size calculation included), regulatory/operational considerations and a list of references. All of this material belongs to Sections 8-11, the operational, assessment and statistical part of the protocol. The subskill that produces it is Step 4, "Clinical Protocol Operations and Statistics", whose instructions live in the file `references/04-protocol-operations.md`.